**Session thread streams don't replay: open, list, deduplicate**

A session thread's stream in Claude Managed Agents (beta) doesn't replay earlier events. The event list has a timing gap as well: right after `session.thread_created`, the list for a workflow run's thread can be empty, because the server writes the thread's first event afterward. Combine the two sources in this order:

1. Open the thread's stream.
2. List the thread's events.
3. Skip each streamed event whose `id` the list returned.